**OpenTelemetry tracing in the Anthropic Java SDK**

Native OpenTelemetry tracing was added to the Anthropic Java SDK in version 2.72.0 (2026-10-14). After the upgrade, if an app registers a global tracer provider, the SDK creates spans (timed units of a trace) with it, and they are exported with the rest of the app's traces. Requests also get trace context headers from the global propagator.

To disable tracing, call this on the client builder:

```java
.openTelemetry(false)
```

A client built with `fromEnv()` can be switched off with an environment variable:

```
ANTHROPIC_OPEN_TELEMETRY=false
```